**Federated Claude Console sign-in on Claude Platform on AWS**

Federated sign-in is how Claude Platform on AWS users enter the Claude Console, with AWS IAM controlling access. It takes three steps:

1. Assume an IAM role that has the `aws-external-anthropic:AssumeConsole` permission.
2. In the AWS Console, go to the Claude Platform on AWS page.
3. Pick **Admin** or **Developer**, then click **Sign in**.

The AWS Console issues a JWT (JSON Web Token) and redirects you to `platform.claude.com`. The first time you do this, the platform provisions your Claude Console user just-in-time.